**Q: My MCP server only has tools. Should some of it be something else? Where can I learn the options?**

Look at the part called "Choose what to expose" in the Claude Academy course "Build an MCP server". It treats tools as one of three options, alongside resources and prompts, and it has three lessons. The first, "Choose between MCP tools, resources, and prompts", is about picking among them. The other two cover the options you haven't used yet: "Add a resource to your MCP server" and "Add a prompt to your MCP server". The part sits between the lessons on tool descriptions and error messages and the part on serving your server to other people.